A security engineer at a logistics company is reviewing the AWS account that stores data for a Claude-based dispatch assistant. She finds seven similarly named IAM roles and wants to know whether they are duplicates she can clean up.

They are all needed. Enterprise Frontier Safeguards (EFS), a beta on Claude Platform, offers customer-owned storage, which keeps a workspace's Sealed Safety Data in a bucket in your own cloud account. On Amazon S3, Anthropic reaches that bucket through seven IAM roles, and each one allows a single kind of work.

The names follow this pattern:

```
anthropic-efs-<RoleDigest>-<ending>
```

`RoleDigest` is a value of 20 characters that belongs to this particular setup. The seven endings are `ingest`, `read`, `maintenance`, `media-erasure`, `verify`, `transcripts`, and `review`. She can match each role in the account to its job by reading the ending.